A release engineer maintains a nightly job that runs Claude Code unattended with an API key. One morning the log shows "Your organization has disabled API key authentication", and he starts thinking about regenerating the key or rewriting the script.

The cause sits above his job: the admin of his Console organization turned off API key authentication, so the API rejects the key Claude Code sends. The other recovery steps for this error move a person onto a claude.ai sign-in through `/login`, but his goal is to keep using a key.

For someone who needs API key authentication for automation, the route is to ask the organization admin to re-enable it in the Console. His next step is therefore a request to that admin. This error message requires Claude Code v2.1.169 or later.